**My guess is that AirOps got its biggest quality gain from managing context. True?**

That matches what its CEO said. "Sub-agents are a must-have for managing the context window," Alex Halliday noted in Anthropic's AirOps case study. "Context management has been the single biggest thing that improved our quality." AirOps uses sub-agents from the Claude Agent SDK to handle specific subtasks such as research, drafting and evaluation, each with an isolated context window. It also uses hooks, which let the team add determinism and validation at specific points in a workflow while the agent keeps its autonomous behavior everywhere else.